A developer at a logistics firm learns that her Claude Code sign-in now runs through a company server, and she asks her manager whether colleagues in IT can read what she types.

That server is the Claude apps gateway, a self-hosted service that sits between Claude Code clients and the model provider. The gateway itself doesn't log or store prompt or completion content. What the organization's telemetry collector receives is usage data: the developer's identity, token counts, and the model.

There is an exception she should know about. For each telemetry destination, the organization chooses whether to collect richer telemetry such as logs and traces, and those can include prompts, responses, commands, and file paths. The accurate answer to her question depends on what the administrators turned on for each destination, so she should ask them directly.